`max_tool_iterations` bounds the tool rounds in the `merchant_agent_runtime` turn loop, which runs the merchant agent of Anthropic's `commerce-agents` repository on the Messages API. After that many rounds, the last round runs without tools. The reply's text is the turn's last round, and it comes after the components and the chips. A model before 5.5 gets a different loop, in which a turn ends on its chips.